**I'm building one admin screen to edit budgets for both sessions and scheduled deployments in Claude Managed Agents. Can both use the same rules?**

They need separate logic. A scheduled deployment can carry a budget, and that budget is copied onto each session the deployment fires. On the deployment, the budget can be cleared and later re-added, so an on/off toggle suits it.

A session budget is stricter. It can only be set when the session is created, and adding one afterward is a 400. Once set, you may change the cap (to a value strictly greater than the consumed list cost) or remove it, and removal is one-way. For sessions, offer "change cap" and a clearly irreversible "remove".